Asking Claude "prep me for a 1:1 with [rep]" loads the `manager-report` skill, while asking "which of our champions changed jobs" loads `watchlist`. Plain requests like these are how the skills of the Common Room plugin get started. Besides those two, the plugin's set of ten includes `account-research`, `contact-research`, `call-prep`, `compose-outreach`, `prospect`, `contact-actions`, `roi-attribution` and `weekly-prep-brief`.